**Q: The TPM table from nf-core/rnaseq is already normalized, so that's the file I feed to DESeq2, isn't it?**

No, the counts file is the one meant for that. The nextflow-development skill in Anthropic's Bio-Research plugin names two key outputs of nf-core/rnaseq 3.22.2 and gives each a different role.

`salmon.merged.gene_counts.tsv` holds the raw counts and is the input for DESeq2 or edgeR. `salmon.merged.gene_tpm.tsv` holds normalized expression as TPM values. Both files sit in the `star_salmon/` folder of the results directory. The skill's DESeq2 example accordingly loads the counts:

```r
counts <- read.delim("salmon.merged.gene_counts.tsv", row.names=1)
```